**Code review: a US-only call on Claude Models on Google Cloud (Anthropic managed)**

*Goal of the change:* run inference for a summarization call only in the US. The code is Python, and `client` is the application's existing Claude client. As submitted:

```python
response = client.messages.create(
    model="claude-opus-5-6",
    max_tokens=1024,
    messages=[
        {"role": "user", "content": "Summarize the key points of this document."}
    ],
)
```

The author's note says that the workspace default will be switched to `"us"` in the Claude Console.

**Comment 1 (blocking).** That plan cannot work on this platform. On Claude Models on Google Cloud (Anthropic managed), a workspace's inference geo settings and its workspace geo are not configurable. All inference geos are allowed, the default is `"global"`, and the Console shows both as read-only. The request itself has to name the geography, using `inference_geo` as a top-level argument. Claude Opus 5.6 qualifies, since the parameter is supported on Claude 4.6 and later.

**Comment 2.** Log the location that was really used. The response's `usage` object reports it in an `inference_geo` field.

```python
response = client.messages.create(
    model="claude-opus-5-6",
    max_tokens=1024,
    inference_geo="us",
    messages=[
        {"role": "user", "content": "Summarize the key points of this document."}
    ],
)
print(f"Inference geo: {response.usage.inference_geo}")
```

**Comment 3 (for future ports).** This argument is not portable to every platform. On Amazon Bedrock and on Claude Models on Google Cloud (Google managed), the region comes from the endpoint URL or inference profile, and `inference_geo` is not applicable. It is likewise not applicable on Claude in Microsoft Foundry, where Azure-hosted deployments can keep inference within the United States through the US Data Zone Standard deployment type.